**IT says Salesforce is "set up" for Claude Desktop, but I don't see it doing anything. What am I supposed to do on my end?**

Once your admin has added the marketplace and the MCP server entry, you install the plugin and then connect it.

1. Open **Plugins** in Claude Desktop.
2. Find the section that carries your marketplace's name, select the Salesforce plugin, and click **Add** to install it.
3. Return to **Plugins**. Under **From your organization**, click **Add** next to **salesforce**.
4. Sign in to Salesforce in the browser.

There are two separate **Add** clicks. The first installs the plugin, and the second starts the connection that you complete by signing in.